A startup founder in California writes the schedule for her agent's morning report. Skimming the Terraform schema, she notices the time zone setting is listed among optional attributes and considers leaving it out, or typing "Pacific".

She should do neither. In the Anthropic Terraform provider's `anthropic_beta_deployment` resource, `schedule.cron.timezone` appears under the optional heading, yet its description opens with "Required." Its value is an IANA timezone identifier, such as "America/Los_Angeles" or "UTC", and it is validated against the IANA timezone database, so it must be a name from that database. Her configuration becomes:

```terraform
schedule = {
  cron = {
    expression = "0 9 * * 1-5"
    timezone   = "America/Los_Angeles"
  }
}
```

The `expression` here is a 5-field cron string meaning weekdays at 9am.